**Q: An admin who accepted a risk on our claude.ai Security posture page has since left. Can I still find out it was them, and who else can?**

Yes, through the Compliance API Activity Feed. Accepting a risk is one kind of attestation, a person's recorded statement about a security control. Each attestation activity that a person caused records:

* their user ID
* their email address at the time
* the request's IP address
* the request's user agent

Any key that covers the organization and holds `read:compliance_activities` or `read:org_audit` can read these values. Access continues after the person leaves the organization or their account is deleted. The comment saved with the attestation is never in the activity, and the activity does not show whether one exists.